A clinical professor oversees both housing and consumer matters. He wants the AI tool to know the clinic's jurisdiction and handbook, and he also wants it to take a more teaching-oriented stance on housing cases.

In Claude for Law School Clinics, a plugin from Anthropic's anthropics/claude-for-legal repository, these are two separate professor commands. `/cold-start-interview` is the one-time configuration of the clinic: practice areas, jurisdiction, supervision style and the upload of the handbook or rules.

`/build-guide` then authors a guide for a single practice area. The guide holds intake questions, review gates, cross-plugin checks and a pedagogy posture, which is one of assist, guide or teach. He would write a housing guide to set that area's posture. Because `/build-guide` only tunes skills for one practice area, it does not replace `/cold-start-interview`, and he needs both.